The outreach-composer skill in Anthropic's Small Business plugin has a separate layout for a batch, meaning a sequence sent to a list rather than one prospect. It tells Claude to show one fully worked example and the personalization plan. A table then shows how message 1 opens for each of the other companies, as in this excerpt with made-up names:

```
### How the other 11 open

| Company | Message 1 opens with |
|---|---|
| Corwin & Bay | Facilities Manager posting, Apr 2 |
| Fairmount Commercial | Second location opened in February |
```